**Does the Claude API retry refusals on another model automatically?**

*I assumed that when `claude-fable-5-2` declines a request, Anthropic reroutes it to a different model for me. But my request just ended with a refusal. Is that a bug?*

That is the expected result, because refusal fallbacks are opt-in. If you don't ask for one, a refused request simply stops. To opt in, send the server-side `fallbacks` parameter (a beta feature), which names a model to take over. When Claude Fable 5.2 declines on policy grounds, the API then re-runs the same request on the fallback model inside the same call, with no second request from your code. Include `fallbacks` by default in `claude-fable-5-2` code. The parameter is rejected by the Batches API, is unavailable on Amazon Bedrock, Vertex AI and Microsoft Foundry, and isn't listed for Claude Platform on AWS.